**If I diff the two request bodies of a tool call, what should differ?** *I want a sanity check for my Claude Messages API client before and after the tool runs.*

Only `messages` should change, going by Anthropic's weather example. Both bodies there set `"model": "claude-opus-5-6"` and `"max_tokens": 4096`, and both include an identical `tools` array defining `get_weather`. The first request has one message, the user's question. The second has three: that question, the `assistant` message copied from the first response's `content`, and a `user` message with the `tool_result`. If your diff shows `tools` missing from the second body, your code isn't repeating the whole first request as the example does.